Lars is reviewing a report of open browser pages and sees one entry with no title and no address. He suspects a bug, and he is also unsure how many entries should be flagged as the current page.

In the Claude Messages API, each entry is a `BrowserStateTabEntry`, which describes one open tab in the `tabs` inventory of a `browser_state` block. Its `tab_id` is the caller-assigned identifier for the tab. The `title` and `url` fields describe the page the tab is currently showing, and they may be empty strings. A blank tab legitimately has both empty, so the entry Lars found can be valid.

The `active` field marks the tab that is active after the call. Whenever `tabs` is non-empty, exactly one entry is marked, so a report with two marked entries, or with none, would be the real error.